**Q: One of our developers can't start Claude Code since the update. They had signed in under a different organization, and we force both the login organization and a settings refresh. What's the fix?**

Have them sign out and sign in again:

```bash
claude auth logout
claude auth login
```

Claude Code 2.1.354 changed how the `forceLoginOrgUUID` setting behaves. When it is used together with `forceRemoteSettingsRefresh`, some sessions with a login from another organization no longer start. The change involves both settings in combination, and it affects some such sessions, not necessarily every one. Run the two commands in that order: `claude auth logout` first, then `claude auth login`.